**Comparison: Available and "Coming Soon" Commerce Features in Claude Duet**

When Anthropic introduced Claude Duet, its proactive agent app, it presented some buying and selling features as available and labeled others "coming soon." The table keeps the two groups apart and notes the conditions attached to each.

| Feature | Status in Anthropic's introduction | Condition |
|---|---|---|
| Setting up, designing, and managing a Shopify store | Available | Done through Claude Marketplace connectors and plugins |
| Richer visual editor for a Shopify storefront | Coming soon | Will allow a preview before anything goes live |
| Business purchases with Link, Stripe's digital wallet | Available | In the US |
| Checkout at online stores with Shop Pay from Shopify | Available | In the US |
| Signing in to sites with logins saved in 1Password | Coming soon | Requires the user's permission |

On the selling side, Shopify store management is one use of the over 6,000 connectors and plugins in the Claude Marketplace that Claude Duet can draw on. Other tools it connects to include Gmail, Slack, Intuit QuickBooks, Stripe, Gusto, LinkedIn, Docusign, HubSpot, and Canva. The planned visual editor will let users design the storefront and see it before it is published.

On the buying side, a Link purchase follows a set order. Claude Duet first confirms the item with the user, Link next asks the user to approve the spend, and the payment is then made with a virtual card so that the real card number isn't shared. Shopify appears on both sides: as the store a user runs, and through Shop Pay as a way to check out at online stores.